Refusals that start within roughly an hour and touch every Claude model an end customer calls fit one cause: the encryption key for that region can't be used. They can continue until the key works again. A slower, narrower pattern, where requests are refused only on EFS-covered models and only after up to 24 hours of grace, comes from an unreachable Cloud Storage bucket. Platforms running Enterprise Frontier Safeguards (EFS, beta) on Claude Models on Google Cloud (Google managed) can use these differences to tell a key outage from a bucket outage.